**After telling an AI something personal**

Late one evening, Priya pastes a draft message to her landlord into an AI chat. She has been nervous about sending it, and along the way she mentions that money is tight this month. The next morning she wonders what the AI now knows about her.

"What does AI know about me?" on Claude Academy addresses that question. It begins from the observation that people sometimes ask AI things they wouldn't broadcast, and names medical questions, money worries, and emails they're nervous to send as examples. It then takes up what an AI actually knows when someone gives it such details. Priya's situation matches two of those examples. To find the item, she opens Claude Academy's "How AI works" collection and looks in the part called "Learning the basics."